The `granted` set in this `confirm` pattern for the beta browser toolset (Anthropic's Python SDK) stores approvals keyed by member name, page URL and exact input. Members outside `GATED` pass automatically. Gated ones go to a person through your own `ask_user()`, and a yes covers only that input on that page. A tab with no URL, or with a scheme other than `http` or `https`, has no web origin and is asked about every time.

```python
import json
from urllib.parse import urlsplit
from anthropic.tools.browser import BetaConfirmContext

GATED = {"javascript_exec", "file_upload"}

def shown(value: object) -> str:
    return json.dumps(value, ensure_ascii=True, indent=2)

def make_confirm():
    granted: set[tuple[str, str, str]] = set()

    def confirm(context: BetaConfirmContext) -> bool:
        name = context.member
        if name not in GATED:
            return True
        detail = shown(context.input.to_dict())
        page = context.tab_url
        where = shown(page) if page else "a tab with no URL"
        question = f"Allow {name} on {where}?\n{detail}"
        if page is None or urlsplit(page).scheme not in ("http", "https"):
            return ask_user(question)
        key = (name, page, detail)
        if key not in granted and ask_user(question):
            granted.add(key)
        return key in granted

    return confirm
```